Each problem found in a screened non-disclosure agreement gets a YELLOW or RED rating and three entries: a description, what could go wrong, and specific language or an approach to fix it.

```
### [Issue 1 -- YELLOW/RED]
**What**: [description]
**Risk**: [what could go wrong]
**Suggested Fix**: [specific language or approach]
```

These Issues Found blocks come after a Screening Results table, where criteria such as Mutual Obligations, Definition Scope, Term and Standard Carveouts receive PASS, FLAG or FAIL plus notes. They come before a Recommendation and a numbered Next Steps list. This layout is the NDA Triage Report template of `triage-nda`, a skill in the Legal plugin of Anthropic's knowledge-work-plugins repository.